A graduate student signed in to Claude Code months ago and has only just updated it. She heard that plugins enabled on her claude.ai account should now appear in the terminal, but her plugin list hasn't grown.

Her old sign-in may be the reason. Claude Code terminal sessions sync claude.ai plugins from v2.1.273 on, but a sign-in made on an earlier version of Claude Code doesn't cover plugins until Claude Code renews it in the background.

Waiting for that renewal is one option. For quicker access, she can sign in again from inside a session:

```
/login
```

The plugins won't arrive in that same session. After the fresh sign-in, plugin sync begins the next time she starts Claude Code, so the sequence is `/login`, exit, and launch again.